**A script needs an interpreter: is it there?**

Whether an agent can run a script depends on the interpreter and libraries being present where its commands execute. In Claude Managed Agents (beta), the answer follows from the environment type. When the sandbox lives on your infrastructure, software is available only if your worker, the program executing tool calls, makes it available. When Anthropic runs the container, common languages, databases, and utilities are installed already. Those preinstalled runtimes and packages are a cloud environment feature that a self-hosted sandbox gives up.